**Who decides that the visible tools should change?**

Keeping a prompt cache valid while the visible tool set shifts is possible in two ways on the Claude API, and the choice depends on who makes the decision. If Claude should find what it needs in a large library by itself, found schemas can be appended to the request, not swapped in, which is how the tool search tool works. If the application decides, for example on a mode switch, it can add or remove tools between turns with the cached prefix intact. That second route is mid-conversation tool changes, a beta that excludes Claude Sonnet 5.